A recipe app's developer finds a three-hour gap in the objects written to the company bucket last night, with no alert from Anthropic. A colleague who has just subscribed to alerts assumes that no message means a healthy bucket.

Both cases are known gaps in the customer-owned storage events of organization webhooks (beta, Claude API). The events follow a daily check. When writes fail and resume between two checks, both `external_storage.failed` and `external_storage.recovered` might be missed, and the bucket's `status.healthy` doesn't move. Watching objects arrive while sending requests covers that gap.

The colleague's case differs. If a bucket was already failing before the storage events were added to an endpoint, `external_storage.failed` might never come, though `status.healthy` reads `false`. After adding the events, read it with `GET /v1/organizations/external_storage/{external_storage_id}` and the `anthropic-beta: efs-2026-10-01` header.